**I just granted Anthropic access to our Google Cloud Storage bucket. I heard I should wait a while before applying `anthropic_beta_external_storage`. Is that right?**

Yes. Access to a Google Cloud Storage bucket takes 10 minutes to work after it has been granted. The delay matters because the Anthropic Terraform provider activates the storage as part of creating an `anthropic_beta_external_storage` resource, and Anthropic checks the bucket during activation. If a check fails, the apply fails with the failed checks shown, and the following apply replaces the storage. Wait out the 10 minutes after granting access before you run the create.